The same linker error has appeared five times in a row, and the agent that maintains a desktop photo editor's build keeps retrying small variations. Its developer considers writing a function that summarizes the trouble and mails it to a smarter model.

No summary is required with the advisor tool, available in beta on the Claude API (header `advisor-tool-2026-03-01`, type `advisor_20260301`). The executor model doing the work consults a stronger advisor model, and Anthropic's suggested timing block tells the executor that `advisor()` takes no parameters. The task, the tool calls made and the results seen are forwarded automatically.

The block also names two trouble moments for a call, and both belong in the executor's system prompt:

```text
- When stuck — errors recurring, approach not converging, results that don't fit.
- When considering a change of approach.
```

A repeating linker error fits the first line. A plan to swap build systems fits the second.